**`.env` and `docker-compose.yml` decide how a provider change is applied**

`.env` and `docker-compose.yml` are not reread when a Docker Compose install of self-hosted Claude Managed Agents restarts. That matters during a change of inference provider, the service that receives the server's model calls. The change has four steps: put the provider's `inference:` sample in the settings file, give the server the credential, restart the servers, and check the provider. If supplying the credential touched either file, the third step becomes this command:

```bash
docker compose up -d
```